A user-research analyst runs group interviews on Zoom and wants each person's voice delivered separately. Her developer also wonders whether the sound can arrive in 50-millisecond pieces.

Two audio parameters of the `@zoom/rtms` SDK, which receives Zoom RTMS media, settle these questions; both are passed to `client.setAudioParams` before joining. According to the SDK Quickstart in the partner-built Zoom plugin (anthropics/knowledge-work-plugins repository), `dataOpt` is 1 for a mixed stream or 2 for multi-streams, one per participant. Separate voices call for 2. `duration` is the chunk size in milliseconds, and it must be a multiple of 20 with a maximum of 1000. A value of 50 breaks the multiple-of-20 rule, while 40 and 60 satisfy it. The quickstart's own example uses these values:

```javascript
dataOpt: 2,        // AUDIO_MULTI_STREAMS (per-participant)
duration: 20,      // 20ms chunks
```